The Claude Managed Agents beta is open for use with cloud or self-hosted sandboxes, and nobody has to apply to join it. Three requirements remain. You need credentials for the Claude API or for a cloud platform that offers Managed Agents. Every request to a Managed Agents endpoint must carry a beta header, whose value is `managed-agents-2026-04-01` unless the called feature's page instructs otherwise. Finally, for cloud or self-hosted sandboxes, the organization must be one without HIPAA readiness enabled.